The security requirements that a Model Context Protocol (MCP) client faces when local servers are installed have their own Specification Enhancement Proposal (SEP): a Final Standards Track document dated 2025-07-22, numbered SEP-1024. A system of tiers for SDKs was proposed separately on 2025-10-29, also on the Standards Track and also now Final, under the number SEP-1730 and the title "SDKs Tiering System".